Players in an online tabletop campaign can click any message they sent earlier and fix it, and the game-master bot then replays the corrected history to the model. After a move to Claude Sonnet 5.6 (`claude-sonnet-5-6`), turns that follow such a fix start failing with 400 errors.

The cause is the combination of edited history and thinking blocks. These are content blocks of type `thinking` that Claude Sonnet 5.6 can include in a Messages API response, and the bot stores them and returns them with later requests. When a request sends thinking blocks back to Claude Sonnet 5.6, everything that comes before those blocks must be unchanged. A rewritten earlier turn breaks that rule, and the request can be rejected.

The developer can send the history exactly as it was and add the player's correction as a new user message at the end.